A trial without interim looks runs until enrollment is complete, and safety concerns are the stated exception. Oversight in that case comes from two places: continuous monitoring by the investigators, and review of aggregate data by a data and safety monitoring board (DSMB) or safety monitoring committee (SMC). Working under its charter, the DSMB is able to recommend ending the study, even though no formal efficacy or futility analysis is performed. Anthropic's clinical-trial-protocol skill (life-sciences repository) prescribes this content under "If NO Interim Analyses".